Recordings from a music school's online lessons have stopped arriving in its S3 bucket, and Wen, the cloud engineer on call, wants to see on the AWS side where things break.

The school uses Zoom Video SDK BYOS (Bring Your Own Storage), where Zoom writes recordings directly to S3. The BYOS guide in the partner-built Zoom plugin from Anthropic's knowledge-work-plugins repository recommends checking AWS CloudTrail for `AssumeRole` or `PutObject` errors. These match the setup: with Cross Account Access, the IAM role's trust relationship allows Zoom `sts:AssumeRole`, and the IAM policy grants `s3:PutObject` on the bucket's objects.

The guide's example command looks up `AssumeRole` events:

```bash
aws cloudtrail lookup-events \
  --lookup-attributes AttributeKey=EventName,AttributeValue=AssumeRole
```

Wen runs it and reads the results for errors, then looks for `PutObject` errors as well.